**My team already has its permissions set up in Google Cloud. Do we have to give up those credentials to use Claude Models on Google Cloud (Anthropic managed)?**

No, the offering works with existing Google Cloud IAM credentials. IAM is the identity and access management system that controls who can do what in Google Cloud. Anthropic's stated point is that teams can stay within the tools and permissions they already manage. Although Anthropic operates Claude Models on Google Cloud (Anthropic managed) and acts as its data processor, authentication runs on Google Cloud credentials. Anthropic described this arrangement when it announced general availability of the offering on October 22, 2026.